The URL `https://example.com:8443/mcp` is one that Claude is unable to connect to, and the cause is the `:8443` in it. Any address that specifies a port other than the standard HTTPS port has the same problem. Port 443 is where a remote Model Context Protocol (MCP) server has to be reachable before it can serve as a custom connector for Claude.